**Q: The Claude desktop app is showing "This analysis ran out of memory" with a button to raise the limit. I have another Claude Science job going at the same time. I assume I can click it and the other job carries on?**

It won't carry on. Applying the new memory limit stops any running jobs, so if the other job matters, let it finish before you apply the change.

When you're ready, select the button on the **This analysis ran out of memory** notice that raises the limit. Its label names the new amount, for example **Raise limit to 12 GB**. Follow the steps that the desktop app shows. Once the limit is higher, ask Claude to try the Claude Science (beta) analysis again.